Elena is wiring a code review into a chat alert and needs to know precisely which fields a first review returns. In the Claude Cookbook scheduled repository reviewer, a Python recipe for the Claude Agent SDK, the baseline review is a JSON object with three required fields:

```python
VERDICT_VALUES = ["ok", "concerns"]
FINDING_SCHEMA = {
    "type": "object",
    "properties": {
        "id": {"type": "string"},
        "file": {"type": "string"},
        "summary": {"type": "string"},
    },
    "required": ["id", "file", "summary"],
}
FIRST_REVIEW_SCHEMA = {
    "type": "object",
    "properties": {
        "review_id": {"type": "string"},
        "verdict": {"type": "string", "enum": VERDICT_VALUES},
        "findings": {"type": "array", "items": FINDING_SCHEMA},
    },
    "required": ["review_id", "verdict", "findings"],
}
```

Because `verdict` can only be `ok` or `concerns`, her alert needs two branches. Every finding has an `id`, a `file` and a `summary`. The ids matter beyond display: the follow-up review names the previous run's finding ids, and that drives the proof of continuity between runs.